**When a saved access change hasn't shown up yet**

Up to 15 minutes can pass before members of a Claude Enterprise organization see changed access, and a browser refresh may also be needed. The update reaches everyone in the groups tied to the role that was modified. This delay applies to edits of a custom role, whether to its models, connectors, permissions, capabilities, groups, or name, which are made by opening the role under Organization settings > Roles and confirmed with "Save role."